# Reference: what Anthropic stores for Claude Tag

Claude Tag, the Claude app that works in Slack channels, leaves two kinds of stored data with Anthropic for the conversations it works in.

**Transcripts.** Each conversation has a transcript that contains everything Claude read while working. A message deleted in Slack stays in any transcript that already includes it.

**Memory notes.** Claude keeps notes separately for each channel, and how far a note travels depends on the channel type.

| Origin | Where notes go | Where Claude reads them |
|---|---|---|
| Public channel | The channel's notes, and possibly workspace notes | Workspace notes inform replies in every channel in the workspace |
| Private channel | That channel's own store | Only in that channel |

**Inspecting and changing memory.** Anyone in a channel may ask Claude what it remembers there, and may tell it to correct or delete a note. An Owner can view, edit, and delete the notes of a workspace or a channel:

1. Go to **Claude's access > Channels**.
2. Open the workspace's page, or a channel's page when that channel has memory of its own.
3. Open the **⋯** menu and select **View memory files**.

The same files open from the **Memory** tab of the **Activity** page.

**Training and retention.** By default, Slack conversations with Claude aren't used to train Anthropic's models; Anthropic's model training policy describes when data is used. Claude Tag data remains until an admin action deletes it. An organization may also have a retention period set for sessions, in which case check how long data is kept under that period.